**Q: Why is my Zoho Books quarterly number labelled an estimate instead of a profit and loss figure?**

The Zoho Books connector has no report endpoints, so the tax-season-organizer skill in Anthropic's Small Business plugin assembles the number from document lists. It calls `list_invoices` for January 1 through the quarter end with `response_option=3`, which gives the summed `total`, and `list_expenses` for the same range, summed on `total`. Income minus expenses is the net figure.

The skill has Claude label the result an invoiced-and-recorded estimate, not a P&L, and the accountant confirms the basis. A further call, `get_organization`, supplies `country_code`, `currency_code` and `fiscal_year_start_month`. These serve the country check in the skill's Step 0, since the skill covers US federal tax, and set the year-to-date dates.